**I figured `auto` just meant auto-approve everything. Why would a Managed Agents tool call under that policy get denied?**

Automatic approval is the `always_allow` policy. The `auto` permission policy, written `{"type": "auto"}` in a tool override's `permission_policy`, hands each call to the server for an individual decision. The server looks at the tool, the call's input and the session content up to that point. A call it judges safe is allowed, and one it judges high-risk is denied.

Some calls get no judgement at all. Those evaluate to ask, although certain causes produce a deny instead, such as an organization that has run out of credits or reached a spend limit. The policy is set through the Claude API's beta Create Agent endpoint (`POST /v1/agents`, header `anthropic-beta: managed-agents-2026-04-01`).